**`claude_code_team_memory_acl_updated`**

The `claude_code_team_memory_acl_updated` activity in the Claude Compliance API feed (`GET /v1/compliance/activities`) records that an RBAC (role-based access control) group was added to or removed from the Claude Code team-memory ACL, the access list for team memory. Its required `action` takes one of three values: `"set"` for a group that was added or updated, `"removed"` for a group that was taken off, or `"unspecified"`. The required `group_id` is the tagged ID of the RBAC group.